After her first week of reading pull requests in the Model Context Protocol (MCP) project, a computer science student named Hana still cannot tell who answers to whom. She has followed Python's development before and wonders whether that experience helps.

It does, because MCP's technical governance is hierarchical in a way similar to Python, PyTorch and other open source projects. There are four roles. Contributors file issues, make pull requests and join discussions, and this is where Hana stands today. Maintainers drive components, such as SDKs, documentation and Working Groups. Core Maintainers drive the overall project direction and oversee contributors and maintainers. At the top, Lead Maintainers hold final decision authority and are also called BDFL, for Benevolent Dictator for Life. A component question about an SDK thus belongs to the Maintainers' scope, while overall direction belongs to the Core Maintainers.